**`strict: true` in a streamed request**

Setting `strict: true` on a tool turns on strict tool use, the part of Claude's structured outputs that guarantees schema validation on tool names and inputs. When the response is streamed, the tool's inputs have two possible delivery patterns. The whole input can arrive at once at the end of the call, or it can arrive one parameter at a time. Code that reads the stream should be able to handle either pattern.